# Can a small nonprofit afford to win? A decision guide

The grant-rfp-writer skill in Anthropic's small-business plugin counts winning something the organization cannot deliver as a failure mode. Its gotchas file raises three questions that bear on whether a small nonprofit can carry an award.

**1. Can the organization staff the work?**
This belongs to the go/no-go, the skill's decision on whether to bid. Capacity is check 4, and the skill settles it before fit and odds. An attractive dollar figure is the temptation the file names: bidding for that reason and planning to worry about staffing later is its example of the wrong approach. According to the file, one bad performance record closes a lot of doors for years for a small organization.

**2. Is the award paid on a reimbursement basis?**
Under such an award, the organization carries its costs first and is repaid afterward. If that describes the opportunity, the skill asks a specific cash-flow question during the go/no-go. The reason it gives is that floating six months of costs has broken small nonprofits that won.

**3. Who will handle the reporting after the award?**
The skill instructs Claude to say plainly what the ongoing burden is once an award is made. In the file's words, "for a small nonprofit, quarterly narrative and financial reporting is real work that has to be staffed."

The first two questions fall inside the go/no-go, before any drafting begins. The third comes up in the approval statement that precedes submission, which must include the reporting burden, and again on award.